**Telling an interactive Claude Code session from a background job**

To find out whether a Claude Code session is `interactive`, or is a background job that is `attached` or `unattended`, check its session kind. That information began appearing on August 4, 2026, when Claude Code 2.1.221 was released. The command that displays the session kind is `/status`.